On her first week of an internship, a design student is told to get Claude working with the mockup she has been drawing in Sketch, and she can't work out where to turn the connection on. The control is in Sketch's command bar. Claude works with Sketch designs through the Sketch MCP server, which is built in to the Sketch Mac app and runs locally with any open document. Sketch's listing on the Claude marketplace gives three steps for starting it:

1. Make sure Sketch is running.
2. Open a document.
3. Press **S** to open the command bar, type "MCP", and select "Start MCP Server".

The student opens her mockup first, then presses S and picks that command.